In Java, C# and PHP, `BetaManagedAgentsWebFetchToolConfigParams` builds the `web_fetch` override that goes in `configs` on the Claude Managed Agents toolset `agent_toolset_20260401`. The type name is the same in all three SDKs, while construction differs. Java uses a builder passed to `.addConfig` (the `...` marks the builder calls), C# uses an object initializer, and PHP uses the static `with` method and a named argument.

```java
.addConfig(BetaManagedAgentsWebFetchToolConfigParams.builder()...build())
```

```csharp
new BetaManagedAgentsWebFetchToolConfigParams { Enabled = false }
```

```php
BetaManagedAgentsWebFetchToolConfigParams::with(enabled: false)
```